Neither channel is acceptable for stating that the existing organization is free of protected health information (PHI) when two conditions are both true: the company has Legacy Zero Data Retention (ZDR), and it has a Business Associate Agreement (BAA) with Anthropic. The two channels are Anthropic's application site, the Verification Portal, and the account team. A company in this position withholds that confirmation and uses a new organization for Enterprise Frontier Safeguards (EFS), which is in beta.